**The Sign in button on the Claude Platform on AWS page**

**Sign in**, on the Claude Platform on AWS page of the AWS Console, hands you over to the Claude Console. Clicking it makes the AWS Console issue a JWT (JSON Web Token) and redirect you to `platform.claude.com`. If you have never signed in before, the platform provisions your Claude Console user just-in-time. Once you land, the Console is scoped to your Claude Platform on AWS organization, and the sidebar displays **Account managed by AWS** at the bottom-left.